**I assumed I could copy my api.anthropic.com curl command for review notices, swap in the AWS host, and keep the bearer key. Isn't auth the same everywhere?**

Authentication differs between those two documented requests. The `api.anthropic.com` example for List Review Notices (the beta endpoint `GET /v1/compliance/review/notices`, which lists Anthropic's compliance review notices) sends `Authorization: Bearer $ANTHROPIC_API_KEY`. The Claude Platform on AWS example has no such header. It signs the request with AWS SigV4, AWS's request-signing scheme, through this curl option:

```bash
--aws-sigv4 "aws:amz:$AWS_REGION:aws-external-anthropic"
```

The string has four colon-separated parts: `aws`, `amz`, your region, and `aws-external-anthropic`. To port your command, drop the bearer line, add the `--aws-sigv4` option, and supply your AWS credentials with `--user "$AWS_ACCESS_KEY_ID:$AWS_SECRET_ACCESS_KEY"`. The AWS example also sends the `x-amz-security-token` and `anthropic-workspace-id` headers.